**Having Claude Tag change a CI workflow definition**

A team that wants its GitHub Actions configuration updated can ask Claude in a Claude Tag channel. Claude edits the relevant file in `.github/workflows/` and proposes the change in a pull request, with no special handling compared with other files. Pushing the branch and opening that pull request also set off the repository's `push` and `pull_request` workflows, as a human author's actions would. Both abilities apply when the repository's grant level is **Read and write**.